**Q: The DevExpress Office & PDF File API plugin has a skill ending in "pdf-new". What is that one for, and which API does it target?**

Its full name is devexpress-office-file-api-pdf-new, and it targets the new DevExpress.Docs.Pdf API. The skill covers creating, loading, modifying, securing and printing PDF documents with that API. The plugin's Claude marketplace listing characterizes DevExpress.Docs.Pdf as "a modern object-oriented DOM approach for .NET," with DOM standing for document object model. This skill is distinct from devexpress-office-file-api-pdf, which the same plugin includes for work with the DevExpress PDF Document API. In the listing's summary of covered areas, new PDF carries the label CTP.